The README for the intake templates in Claude for Law School Clinics, the legal-clinic plugin in Anthropic's claude-for-legal repository, names four template files for the `/client-intake` skill. They are `immigration.md`, `housing.md`, `family.md` and `consumer.md`. Each file corresponds to one practice area, meaning one field of law in which a clinic handles cases, and the README gives a short list of topics beside every filename.